An airline crew scheduling helper calls Claude through Amazon Bedrock. Its architect plans for one service to send requests and for a separate service, running under a different identity, to resend refused ones to another model at the discounted rate. She looks for a workspace that both services could share.

Amazon Bedrock has no workspaces. The discount is fallback credit (beta `fallback-credit-2026-07-01`), which bills a retry's previously cached tokens at the fallback model's cache read price by way of a token on the refusal. On Amazon Bedrock, including bedrock-runtime, and on Claude Models on Google Cloud (Google managed), that token is bound to the caller identity, so her design should retry under the identity that sent the refused request. The feature is in beta on those platforms and on the Claude API, Claude Platform on AWS, Claude Models on Google Cloud (Anthropic managed) and Microsoft Foundry.